**`browserExternalPageTools` and `disableBrowserExternalNavigation`**

`browserExternalPageTools` and `disableBrowserExternalNavigation` are managed settings keys whose effect extends to the built-in browser of the Claude desktop app. Setting either one restricts that browser in chat and in Cowork sessions of all three kinds: local, full VM sandbox, and remote. The desktop app reads the two keys itself, separately from Claude Code. It takes them from the admin console, or from the device's MDM policy or managed settings file.